**Q: I need to clean nonstandard keywords out of my tool schemas for Claude Sonnet 5.6. I'm not touching any messages, so I can swap the schemas in live conversations, right?**

That assumption is wrong. On Claude Sonnet 5.6, a change to a tool's schema in a running conversation is treated as an edit to earlier turns, and such edits return errors by default in the Messages API.

If the edit is unavoidable, send the `thinking-binding-controls-2026-08-01` beta header and keep this setting for the rest of the conversation:

```json
"thinking": {
  "type": "adaptive",
  "block_binding": { "prefix_mismatch_behavior": "drop_block" }
}
```

The API then removes the thinking blocks that fail and reports them in the response's top-level `input_transformations` array. Use this only as a stopgap, since dropped blocks can increase output tokens.